An app with several tools may need Claude to call one of them without caring which, or it may need `get_weather` specifically. The Claude API has a setting for each need, but neither works on Claude Sonnet 5.5 or 5.6, Claude Opus 5.5 or 5.6, Claude Mythos 5.1 or 5.2, or Claude Fable 5.1 or 5.2, where such forced tool use fails with a 400. On models that allow forcing, the first need is met by `tool_choice` `{"type": "any"}` and the second by naming the tool:

```json
"tool_choice": {"type": "tool", "name": "get_weather"}
```